`search_knowledge_base` is an example of a custom tool that feeds citable content to the Claude Messages API. Its definition is an ordinary one, made of a `name`, a `description` and an `input_schema` with one required string, `query`. The dictionary goes into the `tools` list of the request. The citable part comes later, when your application answers the call with a `tool_result` made of `search_result` blocks.

```python
knowledge_base_tool = {
    "name": "search_knowledge_base",
    "description": "Search the company knowledge base for information",
    "input_schema": {
        "type": "object",
        "properties": {"query": {"type": "string", "description": "The search query"}},
        "required": ["query"],
    },
}
# Python SDK: client.messages.create(..., tools=[knowledge_base_tool], ...)
```